`whiteboard_id` is the identifier that Zoom Whiteboard MCP (Model Context Protocol) uses for a whiteboard. According to the Whiteboard MCP reference in the partner-built Zoom plugin for Claude, it matches the URL segment that comes after `/wb/db/` in a whiteboard link. With placeholders in angle brackets, such a link has this form:

```text
https://us05whiteboard.zoom.us/wb/db/<whiteboard_id>/p/<number>
```

The numeric `/p/...` segment is not the Whiteboard MCP identifier.